An engineer comes back from leave and inherits a half-finished investigation. Her colleague used AI on it for days, yet all she has is a two-line conclusion. Firecrawl had this problem before it adopted Claude Tag, Anthropic's agent for team channels. Its engineers worked in Claude Code, teammates ran their own Claude chats, and in January the company built a Claude-powered bot for its support system, but most of that work happened in sessions only one person could see. "Someone could investigate a problem with AI, but the rest of the team saw only the answer or the pull request they chose to share," said Eric Ciarla, Firecrawl's cofounder and Chief Growth Officer. Anthropic's case study says whoever picked up the work next had to rebuild the background, assumptions and failed attempts left in the first person's session.